Video Generator is a plugin listed in the Claude marketplace, and its maker is MegaScenes. The developer calls it a "motion card studio." By MegaScenes' description, the plugin takes text cards arranged in order and turns them into a finished MP4 video file that has animated titles, accent shapes and transitions. That video is then saved in the user's MegaScenes library.